Linked billing, a Claude Platform OAuth feature in beta, lets your app bill requests to an organization that someone has linked to it. That billing is real during testing as well. When the linked organization belongs to a test user, a person you named to try the app before it is live, Anthropic charges that organization for the requests you bill to it, exactly as it would charge any customer.